An event-planning agent written in Python gives Claude several tools for venues, catering and invitations. Its code gathers the tools in whatever order they happen to load, and splices the organizer's latest guest count into the middle of the standing instructions. Cost savings on repeated context are erratic.

Prompt caching in the Claude API matches on the request prefix, so any byte change invalidates everything after it. How the request is assembled decides whether the cache is hit. Three architectural concerns follow:

- **A frozen system prompt.** The standing instructions stay identical from call to call.
- **A deterministic tool order.** The tools are listed in the same sequence every time.
- **Placement of volatile content.** A changing value such as the guest count breaks the match for all text behind it, so it belongs after the stable material.

After restructuring, the developer can read `response.usage.cache_read_input_tokens`. A zero across repeated identical-prefix requests means that something is still varying.